**Choosing between Claude Opus 5.6 and Claude Sonnet 5.6. On the spec sheet, where do they differ?**

Among the headline specs, price is the difference. Claude Opus 5.6 costs $4 per million input tokens and $20 per million output tokens. Claude Sonnet 5.6 costs half of that, at $2 for input and $10 for output.

The remaining headline figures match. Both give you a context window of 1M tokens and a max output of 128K tokens on the synchronous Messages API. Both use adaptive thinking that's always on, meaning the model decides how much to think, steered by the effort parameter. That parameter defaults to `medium` on the Claude API for each. Their reliable knowledge cutoff, the date through which knowledge is most extensive and reliable, is October 2026.